**Our requirements change every time markets move or a rule is updated. Why would the Strands Agents SDK fit that kind of environment?**

Anthropic's financial services guide to building autonomous AI agents points to the model-driven architecture of Strands Agents, the open source SDK for building Claude-powered agents. According to the guide, that architecture particularly suits financial analysis, because requirements there evolve rapidly with market conditions. The guide says the SDK's simplicity lets financial teams iterate quickly. They can adjust how an agent behaves for new regulations, market conditions or investment strategies, and they can do it without rebuilding infrastructure.